A warehouse shift supervisor spends much of her day working in Claude, and every time she has an HR question she has to leave it, open another tab, and hunt through her company's HR system. She wants to ask the question where she already is.

Sana from Workday, a plugin listed in the Claude marketplace, is meant for this. Its listing says it lets people use Sana in Claude "to get answers and take action in Workday without switching tools." She would add it with the "Add to Claude" button on the listing page.

One condition applies. What the plugin can do depends on her organization's entitlements and configuration, so the answers and actions available to her are set by what her employer is entitled to and how it has been configured.